**Q: Each Claude API call in my agent starts responding quickly, yet users still wait ages for an answer. What am I missing?**

Count the calls. An agent's latency depends on how many times it calls the model, which you can think of as calls × TTFT, where TTFT (time to first token) is the wait before any response appears. An agent that takes five calls to answer pays five TTFTs, plus the time spent waiting on tools in between. The levers for agent loop efficiency aim to make fewer calls and to parallelize the calls that have to stay. They include making fewer round trips, handing independent work to subagents, and compacting long conversations in the background so no turn waits on it.